**Q: What can leave a session once I enable web search and fetch on self-hosted Claude Managed Agents?**

Session text can travel out through two channels: the search queries an agent issues with `web_search` and the URLs it requests with `web_fetch`. Either can carry words from the session. The recipients are the search service that your inference provider uses and the sites that the agent reads. As an example, an agent working on a task might put a phrase from the conversation into its query, and that phrase then reaches the search service. Weigh this before enabling the tools. When queries and URLs must stay under your control, provide web access through your own MCP server instead.